Dashboards account for three of the tools available for Mixpanel data in Claude: List-Dashboards, Get-Dashboard and Create-Dashboard. Queries account for two, Get-Query-Schema and Run-Query. Reports are served by Get-Report and replays by Get-User-Replays-Data. Each of these seven tools is supplied by the Mixpanel connector, listed in the Claude marketplace on claude.com.